Critical, High, Medium or Low: one example slash command for Claude Code asks Claude to give every vulnerability it finds one of these severities, along with the file and line number, a description and a recommended fix, and to prioritize by severity. The search covers hardcoded secrets, insecure data handling, authentication and authorization problems, XSS and SQL injection, plus whether validation, encoding, defaults, error messages and logging are safe. The command is `/security-review` from the plugin-dev plugin in anthropics/claude-plugins-official, and its frontmatter includes:

```markdown
allowed-tools: Read, Grep
model: sonnet
```